**Fan-out in Claude Tag**

Fan-out is the way to hand several independent tasks to Claude Tag, which is Claude working in Slack through `@Claude` mentions. You post the list of tasks in a channel thread and ask for one new thread per task. Claude then creates a top-level message for each task in that same channel and does the work in the replies beneath each message. Back in the thread where you made the request, it replies with a link to every new thread.